**The life of a checkpoint signing key**

Each organization with Access Transparency has a transparency log (beta) whose state is summarized in checkpoints, short signed statements committing to all entries. The keys behind those signatures pass through three stages, and one record follows them throughout: Anthropic's published key fingerprints table. It is kept outside the API so that the path serving the log cannot modify it.

**Announcement.** A planned key enters the table 30 days or more ahead of its first signature. When the change is a planned rotation, the `log_keys` array returned by `GET /v1/compliance/transparency_log/keys` shows the key during that period too. Teams with their own verifier use this window to record the replacement fingerprint and its switch date, finishing before that date arrives.

**Service.** Two keys are listed:

| Key hash | Algorithm | Signing since | Role |
| --- | --- | --- | --- |
| `1dff5fe4` | `ecdsa_p256_sha256` | 2026-08-17 | Current signing key |
| `acf4766b` | `ml_dsa_65` | 2027-02-05 | Signs alongside `1dff5fe4` from that date |

A key that replaces the ECDSA key begins service on a switch date. That day Anthropic starts signing with it and reissues the latest checkpoint of every organization under it, whether or not the organization's log has gained entries.

**Retirement.** A key that stops signing keeps its row, together with the dates it served.

Because announced, active and retired keys all appear, the table can act as the test of legitimacy. A key with no row is not legitimate, and its presence in a `GET /v1/compliance/transparency_log/keys` response does not change that. Any key held locally, whether saved from an earlier API response or pinned by tooling, should be compared with the table.